**How long can the science handouts and teacher plan from the differentiation skill get? I heard five pages for the plan and two per worksheet.**

Those numbers are correct. For science lessons, Anthropic's `k12-lesson-differentiation` skill, published in the GitHub repository anthropics/k12-teacher-skills, caps the teacher document at 5 pages and each student worksheet at 2 pages. The teacher document is an integrated differentiated lesson plan organized by phase, so one plan covers all tiers as it moves through the lesson. The skill pairs that single plan with three student-ready worksheets and rules out writing three separate per-level lesson plans.